**Checking a gateway before relying on second-model guidance in Claude Code**

Whether a gateway passes requests along to the Anthropic API intact decides if Claude can consult a second model in a Claude Code session routed through it. A gateway, or its upstream, may not recognize the tool involved. This condition holds for LLM gateways set up with `ANTHROPIC_BASE_URL`, and the tool it governs is the advisor, the deprecated Claude Code feature that returns guidance from another model at key moments in a task.